A freelance web developer juggles a personal account and a client account. In one afternoon he needs to change accounts, pick a different model, adjust how often Claude stops to ask him, and hand over a file. He has been hunting through menus for each.

These controls all sit in the prompt box at the bottom of the chat panel in the Claude Code extension for VS Code:

- **+** attaches a file.
- **/** opens the command menu, where he runs commands, changes settings, or switches accounts.
- The model name, when clicked, changes the model and how much it thinks.
- The mode name, for example **Auto**, sets when Claude asks for permission.
- The arrow sends the prompt.

For the account change he clicks **/**, and for the permission behavior he clicks the mode name.